Claude Opus 4.6 served as the judge for Anthropic's runs on DeepResearch Bench II, a benchmark of research tasks scored against expert-derived binary rubrics. It graded answers following the benchmark's own rubric protocol. The original benchmark relies on a different judge, and an Anthropic model acting as judge may favor Anthropic's house style. Anthropic's resulting scores for Claude Sonnet 5.5, Claude Opus 5.5, Claude Fable 5.1, and Claude Fable 5.2 cannot be compared with the benchmark's leaderboard.